The 4D Framework for AI Fluency is a model taught in Claude Academy's AI Fluency for Builders course. It consists of four competencies: Delegation, Description, Discernment, and Diligence. Delegation is deciding what AI handles, Description is communicating what you need, Discernment is evaluating what AI returns, and Diligence is owning the final result. The course explains how each of the four applies to a builder's daily work.